**Decision guide: which Zoom Meeting SDK recording callback to fill in**

In the Zoom Meeting SDK for Windows, recording events reach an app through the `IMeetingRecordingCtrlEvent` listener interface. This guide matches common needs to the callbacks described in the local recording example of the Zoom plugin's meeting-sdk skill (anthropics/knowledge-work-plugins).

**The app asked for permission and needs the answer.** After a call to `RequestLocalRecordingPrivilege()`, the result goes to `onLocalRecordingPrivilegeRequestStatus(RequestLocalRecordingStatus status)`. Handle `LocalRecordingRequestStatus_Granted`, `LocalRecordingRequestStatus_Denied` and `LocalRecordingRequestStatus_Timeout`, and keep a default branch for other values, as the example does.

**The app is the host and must decide on a request.** Use `onLocalRecordingPrivilegeRequested`, which supplies a handler. The example logs the requester and leaves both answers commented out:

```cpp
void MeetingRecordingCtrlEventListener::onLocalRecordingPrivilegeRequested(
    IRequestLocalRecordingPrivilegeHandler* handler
) {
    if (handler) {
        std::cout << "Recording privilege requested by user: " 
                  << handler->GetRequesterId() << std::endl;
        
        // Auto-approve (or implement your logic)
        // handler->GrantLocalRecordingPrivilege();
        // handler->DenyLocalRecordingPrivilege();
    }
}
```

**The app wants to show conversion progress.** `onRecording2MP4Processing(int iPercentage)` reports how far the conversion to MP4 has gone.

**The app needs the finished file's location.** `onRecording2MP4Done(bool bsuccess, int iResult, const zchar_t* szPath)` signals completion. On success, `szPath` is where the recording was saved, and on failure, `iResult` is the error code.

**The app uses a custom UI recording layout.** The relevant method is `onCustomizedLocalRecordingSourceNotification(ICustomizedLocalRecordingLayoutHelper*)`.

**The app deals with smart recording.** Two callbacks apply: `onEnableAndStartSmartRecordingRequested(IRequestEnableAndStartSmartRecordingHandler*)` for the request and `onSmartRecordingEnableActionCallback(ISmartRecordingEnableActionHandler*)` for the enable action.